**Accept Edits mode and prefixed filesystem commands**

Accept Edits mode in Claude Code was improved in versions 2.1.97 and 2.1.98 to auto-approve filesystem commands prefixed with safe environment variables or process wrappers. The changelog's examples are:

```bash
LANG=C rm foo
timeout 5 mkdir out
```

Version 2.1.97 also made two other modes, auto mode and bypass-permissions mode, auto-approve sandbox network access prompts.